`xhigh` effort on Claude Opus 5.5 used 655–722 output tokens, with 234–275 thinking tokens, across the three runs of Anthropic's effort sweep. `max` effort on the same model and prompt used 3,352–6,835 output tokens, with 2,958–6,427 thinking tokens. Effort is the Claude API setting that decides how many tokens Claude spends on a response. These ranges come from a single short prompt about microservices, and other prompts and models give other counts.